Which earlier decisions bear on this matter, what principles do they set out, and what does a complicated argument amount to? Answering such questions can mean reading through large volumes of commentary, statutes, and cases. Handing that reading to a large language model lets lawyers spend their attention on strategy and deeper analysis. Expediting legal research in this way is one of the indicators for using Claude on legal material.